The GrowSurf plugin for Claude needs two things from the user before work begins. The user connects their GrowSurf account and then chooses which program to work with. The Claude marketplace listing puts it this way: "Connect securely with your GrowSurf account and choose which program to work with." A program here means a GrowSurf referral or affiliate program.